**Worked example: following meeting 123456789 over a Zoom WebSocket**

The Zoom plugin guide "Retrieve Meeting Details and Subscribe to Events" (anthropics/knowledge-work-plugins) lays out the runtime of its REST API + WebSockets pattern in three steps: get details with `GET /meetings/{meetingId}` (`zoom-rest-api` skill), connect to `wss://ws.zoom.us/ws?subscriptionId=...` with a Server-to-Server OAuth access token (`zoom-websockets` skill), and filter the arriving events by meeting ID. This example traces the first and third steps for one meeting.

The program calls `trackMeeting('123456789')`:

```javascript
const trackedMeetings = new Set();

async function trackMeeting(meetingId) {
  const meeting = await getMeetingDetails(meetingId);
  trackedMeetings.add(String(meeting.id));
  return meeting;
}
```

Inside it, `getMeetingDetails` sends a GET request to `https://api.zoom.us/v2/meetings/123456789` with the header `Authorization: Bearer` followed by the access token. The returned ID is stored as a string.

Every incoming message then meets a check that the guide labels critical:

```javascript
const { event: eventType, payload } = event;
const meetingId = String(payload?.object?.id);

if (!meetingId || !trackedMeetings.has(meetingId)) {
  return;
}
```

An event for a meeting outside the set stops here, unprocessed. An event for 123456789 continues to a switch on the message's `event` field, which has four cases. For `meeting.started` and `meeting.ended`, the handler logs the topic from `payload.object.topic`. For `meeting.participant_joined` and `meeting.participant_left`, it logs the name in `payload.object.participant.user_name`. The `meeting.ended` case also runs `trackedMeetings.delete(meetingId)`, so later events for that meeting fail the check.